Co-folding confidence tells on-target from off-target binding only roughly, and a binder report has to say so. With that caveat stated, results are laid out per design × per panel protein, recording confidence and whether any pose forms. Low values are the goal for paralogs and off-targets, while orthologs count as predicted cross-reactivity, desirable or undesirable according to the use case. This is how the binder-gauntlet dossier template, in the anthropics/life-sciences repository, handles specificity and species cross-reactivity.